# How to try an advisor in Claude Code for one session

Claude Code's advisor is a second, typically stronger model that Claude consults at key moments of a task. The feature is deprecated and turns off in January 2027 unless you set `CLAUDE_CODE_ENABLE_DEPRECATED_ADVISOR` to `1` (Claude Code v2.1.353 or later). It isn't available on Amazon Bedrock, Google Cloud's Agent Platform or Microsoft Foundry.

**1. Launch with the flag.**

```bash
claude --advisor opus
```

For this session only, the flag takes the place of your `advisorModel` setting, and the saved value stays as it was. Running `claude --help` won't show `--advisor`, although the flag works.

**2. Name the model.** The aliases `fable`, `opus` and `sonnet` each resolve to Claude Code's default version for that family. A full model ID, such as `claude-opus-5-5` or `claude-haiku-5-5`, also works. Haiku 4.5 isn't a valid choice, because it can call an advisor but can't act as one.

**3. Know what stops the launch.** Claude Code exits with an error in four cases:

* The session's main model doesn't support the advisor.
* The model you passed can't act as an advisor.
* An `availableModels` allowlist excludes the model you passed.
* You asked for Fable, and your account still requires the consent to bill Fable usage to usage credits.

A background session treats the same four cases differently: it starts without the advisor and does not exit.

**4. Check the rank.** An advisor must rank at or above the main model. When the model you pass is a valid advisor but ranks lower, the launch succeeds in foreground and background sessions alike, and your main model works without the advisor.